Amara runs the identity provider (IdP) for an engineering department, and it accepts only return addresses that were approved beforehand. Several engineers want to sign in to a remote Model Context Protocol (MCP) server from their terminals, and she fears a new approval request for every session.

One entry covers the default case. The MCP Inspector's command-line client (CLI) and terminal interface (TUI) deliberately share one default OAuth callback:

```
http://127.0.0.1:6276/oauth/callback
```

It is a dedicated loopback listener, so it doesn't collide with a running web Inspector, whose default callback is on port 6274. On any IdP that requires pre-registered redirect URIs, this URL should be registered before the CLI or TUI is used. The default is predictable on purpose: Amara registers it once and it is reused. The redirect URI must match her registration exactly.